A developer at a property management firm has been copying rows out of a rent ledger CSV and pasting them into her prompt. She would prefer to hand over the file itself, so that the Python Claude writes can open it and do the totals.

With code execution, the Messages API tool that runs Claude's Python in a container on Anthropic's side, a file reaches the container in two steps. First, she uploads the ledger with the Files API, which returns a file ID. Second, she puts that file ID in her message, inside a `container_upload` block.

Both steps are part of the job: the upload produces the ID, and the block carries that ID in the message. The file is then loaded onto the container, where Claude's code can open it. Her request also needs the code execution entry in its `tools` list.